**Q: If I restrict who can use Claude Tag, does that only cover channels? I assumed DMs had their own user list.**

One setting covers both. `Who can tag Claude` decides who can use Claude Tag, which is Claude working in your team's Slack, and it applies to channels and direct messages alike. To change it, open the Claude Tag page at claude.ai's Organization settings › Products › Claude Tag, click `Edit` on the `Who can tag Claude` row, choose an option, and click `Save`. The default is `Anyone in your connected Slack workspaces`. The restrictive option is `Only members of your organization` on a Team plan and `Only roles with Claude Tag access` on Enterprise. The separate `Direct messages` row holds the `Allow direct messages` toggle.